**Q: Am I right that `terraform apply -replace` would get my disabled Anthropic telemetry destination back to enabled? I'd like to stay in Terraform if possible.**

Yes, `terraform apply -replace` does give you an enabled destination, but there is a risk in the order of operations. It deletes the old OpenTelemetry destination first, so export stops if the API refuses the new one. Anthropic's Terraform provider does not change a destination's `state`, the attribute that says whether it receives deliveries. To enable the existing destination again after the API disables it, use the Console or the API.